**Q: Our Claude Desktop deployment runs on our own inference provider. What stops someone from sending model requests to that provider from some other app or configuration?**

Your provider's access policies do. Use them to set who can send model requests to the provider. The control applies whichever app or configuration the requests come from, so it isn't tied to the settings on a particular Claude Desktop install. That matters because the Enterprise Admin Console alone doesn't keep a device on your settings: a user can sign out or delete the app data, and your provider's access policies still apply afterward. It is one of three controls that keep working in that situation, alongside device management and network controls.